Marta administers the build servers for a publishing house. A developer hands her a Node.js job that calls Claude through AWS Bedrock, and she cannot find a key anywhere in it. The client is created with nothing between the parentheses:

```js
import { AnthropicBedrock } from '@anthropic-ai/bedrock-sdk';

const client = new AnthropicBedrock();
```

She needs to know what to prepare on the server before the job runs.

With the Anthropic SDK for AWS Bedrock (`@anthropic-ai/bedrock-sdk`), calling `new AnthropicBedrock()` without arguments assumes that AWS credentials have been configured in a way the AWS Node SDK recognises. Typically that is a shared `~/.aws/credentials` file or two environment variables, `AWS_ACCESS_KEY_ID` and `AWS_SECRET_ACCESS_KEY`. Marta sets both variables for the job and leaves the code unchanged. In non-Node environments where the default AWS credential provider chain isn't available, such as Vercel Edge Runtime, the client can instead take a custom resolver through `providerChainResolver`.